**Sorting out a 403 from a Claude Tag channel lookup**

An HTTP 403 from `GET /v1/organizations/claude_tag/slack_channels/{id}` can stand for any of four errors, so the status alone does not identify which one occurred. The response body distinguishes them at `error.details.error_code`, where the listed values are `api_key_scope_missing`, `claude_tag_writes_not_enabled`, `compliance_configuration_restricted` and `organization_level_scoped_api_key_required`. Error handling should also allow for the Claude API's general HTTP errors, which the beta Get Slack Channel endpoint for Claude Tag can return as well.